A developer's manual review, when it is the only quality check on Claude API outputs, can gate free wins and nothing more. Free wins are cost changes that leave output quality intact, such as prompt caching and batch processing. Tradeoffs, which give up intelligence for lower cost through budgets, effort, model choice or multi-model architectures, are never cleared by manual review and still need an eval.